A freelance developer has agreed to connect a client's booking software to Intuit's services, and she would rather do the setup inside her AI-enabled coding environment than piece it together alone. The Claude marketplace on claude.com lists a plugin for this purpose called Intuit Developer. Its tagline reads "Build and test integrations with Intuit APIs." According to the listing, Intuit Developer helps developers set up an Intuit API integration from an AI-enabled development environment, which matches how she wants to work. An API, or application programming interface, is the channel through which her software would talk to Intuit's. To get the plugin, she opens its page at claude.com/marketplace/plugins/intuit-developer-connector and selects "Add to Claude", a link that opens in a new tab.